Before shipping round four of a code-review bot, the lead asks two questions: what changed since round three, and what has changed in total since the start? The developer has been pasting both comparisons into a side document.

A `Variant`, one tested version in the hillclimb/v2 `state.json` behind Claude's hillclimb eval report, can hold both in its optional `diffs` object. It has two arrays, and each entry is `{ rel_path, unified_diff }`. The `incremental` array compares vN with vN-1 and comes from `change.patch`. The `cumulative` array compares vN with the baseline and is recomputed from snapshots.

```ts
diffs?: {
  incremental: [{ rel_path: string, unified_diff: string }],
  cumulative:  [{ rel_path: string, unified_diff: string }],
}
```

For `v4`, the lead's first question is answered by `incremental` (v4 against v3) and the second by `cumulative` (v4 against the baseline).